**What do I change when `stop_reason` comes back as `"max_tokens"`?**

*New to adaptive thinking on the Claude API. I see this stop reason in my logs and don't know which setting to adjust.*

You have two fixes: raise `max_tokens`, or lower the effort level in `output_config.effort`. That stop reason means the response hit the output cap. With adaptive thinking (`thinking: {type: "adaptive"}`), Claude decides how much to reason, and both its thinking and the response text count against the same `max_tokens` limit. The value has to leave room for the two together.

Raising the limit gives Claude more space. Lowering effort reduces how much it thinks, which leaves more of the limit for the reply. The parameter is spelled `maxTokens` in the Java and PHP SDKs and `MaxTokens` in C# and Go.